# How to set up Salesforce for Claude Desktop in the Enterprise Admin Console

These steps assume that a Salesforce admin has already registered Claude Desktop as a local-machine agent in Salesforce's Headless Toolkit App, activated the **Salesforce** MCP server, and handed you the agent's **Consumer Key**. You don't need the consumer secret, because the agent runs on users' machines.

**Add the marketplace.** On claude.ai, open **Organization settings**, then the **Plugins** page under **Desktop 3P**. Click **Add** under **Plugin marketplaces** and pick **Salesforce** from the **From partners** list. Check that **Ref** reads `claude-prod-ga`, put nothing in **Installation**, and click **Save changes**.

**Add the server.** Still in **Organization settings**, switch to the **Connectors** page under **Desktop 3P**. Under **Managed MCP servers**, click **Add → Blank** and enter these values for a production org:

| Field | Value |
| - | - |
| **Name** | `salesforce` |
| **Transport** | **Streamable HTTP** |
| **URL** | `https://api.salesforce.com/platform/mcp/v1/platform/headless` |
| **OAuth** | **Bring your own client** |
| **Client ID** | Your Consumer Key |
| **Authorization server** | `["https://login.salesforce.com"]` |
| **Callback host** | `localhost` |

Click **Save changes**.

**Send users their part.** Each person finishes the setup in Claude Desktop:

1. Open **Plugins** and find the section that carries the marketplace's name.
2. Select the Salesforce plugin there and click **Add** to install it.
3. Return to **Plugins**, look under **From your organization**, and click **Add** beside **salesforce**.
4. Sign in to Salesforce in the browser.